**Bucket-level controls that surround EFS data in Amazon S3**

Apart from the IAM roles it creates, the Terraform setup for an Enterprise Frontier Safeguards (EFS) customer-held bucket configures the bucket itself to refuse whole classes of request.

The settings come first. All four public access block flags are `true`, so public ACLs and public policies are blocked. Object ownership is `BucketOwnerEnforced`, and versioning is `Enabled`. Default encryption uses the KMS key that the same file creates:

```hcl
rule {
  bucket_key_enabled = true
  apply_server_side_encryption_by_default {
    sse_algorithm     = "aws:kms"
    kms_master_key_id = aws_kms_key.retention.arn
  }
}
```

The bucket policy adds denials that apply to principal `*`. `RequireTls` refuses `s3:*` when `aws:SecureTransport` is `false`. `OnlyThisStacksAnthropicRoles` and `NoAnthropicRoleUnderAPath` together refuse `s3:*` to every role named `anthropic-efs-*`, with one exception: a role without a path, in the bucket's own AWS account, named `anthropic-efs-<role_digest>-*`. The digest is a 20-character value specific to the bucket. These two statements also catch a customer's own roles, so a role that needs the bucket, including the one that runs Terraform, should have no `anthropic-efs-` in its name or path. A further denial, `NobodyHardDeletesSlabVersions`, blocks `s3:DeleteObjectVersion` on `slab/*` and `safeguards-data/slab/*` and must be removed before emptying the bucket.

The policy has one allow statement, `S3DeliversInventoryReports`. It lets `s3.amazonaws.com` call `s3:PutObject` under `inventory/` and `safeguards-data/inventory/`, where the bucket's four daily Parquet inventories land. The write is accepted only if `aws:SourceAccount` is the bucket's account, `aws:SourceArn` is the bucket's ARN, and `s3:x-amz-acl` is `bucket-owner-full-control`.